**Q: Pull policy for sandbox images that are already loaded on the nodes? Prepping a Kubernetes upgrade of self-hosted Claude Managed Agents, 0.16.0 to 0.20.0, with three sandbox values files.**

Use `IfNotPresent`. When you upgrade from 0.16.0 or earlier and your images are preloaded on nodes, `image.pullPolicy` needs that value in every sandbox values file (such as `cma-values.yaml`), or sandboxes don't start:

```yaml
image:
  pullPolicy: IfNotPresent
```

In your case that means all three files. Make the edit in the copies that you placed in the new archive's top directory.